**Length limits for a new RBAC Group name**

A new name sent to the Claude API for an RBAC Group has to have a length between 1 and 255, so an empty string falls below the minimum. The value is optional and may be a string or null. It travels in the request body of Update RBAC Group, an endpoint for Claude Enterprise organizations only, as in this example:

```json
{"name": "Engineering"}
```

The field is called `name`, and the endpoint has no other body parameter. Groups with source type `"scim"`, which come from an identity provider, cannot be renamed via the API.